Pavel's continuous-integration job runs an agent with nobody present to approve anything. Occasionally the job finishes with half the work undone, and he has to read the transcript to discover that a tool call was turned down automatically.

The event stream of the Claude Agent SDK for TypeScript reports these denials. Version 0.3.223 made bare headless sessions emit `system/permission_denied` stream events when a tool call is auto-denied. Bare headless means a run with `-p`, or an SDK `query()` call without `canUseTool`.

Pavel's script calls `query()` without `canUseTool`, so it qualifies. On 0.3.223 or later he can watch the stream for `system/permission_denied` events, count them, and fail the job or print a warning when any appear.